**Should you worry about a throwaway script Claude wrote?**

Not necessarily. When a current model such as Claude 4.6 or later or Claude Haiku 4.5 writes a small Python script to try out an idea, it is using the file as working space ahead of the final output, and this can lead to better agentic coding results. The only cost named is what stays in the directory. A developer who dislikes leftovers can tell Claude to remove, at the end of the task, whatever temporary files, scripts, or helper files it made for iteration. Anthropic supplies a sample cleanup prompt with that instruction.